**How do I give Nano Banana 2 more than one photo, and how do I tell it which is which?**

In the QuickDesign CLI, repeat the `--reference-image` flag. The QuickDesign skill (anthropics/claude-plugins-community) says up to about 5 references are well supported, and Nano Banana 2 labels them in submission order as `@Image1`, `@Image2` and so on:

```bash
quickdesign image generate --model nano-banana-2 --reference-image avatar.jpg --reference-image product-side.jpg --reference-image product-top.jpg --aspect-ratio 9:16 --resolution 2K -p "..." -o ./edit.png --wait
```

Here the avatar is `@Image1`, the product's side view is `@Image2` and its top view is `@Image3`, and the prompt refers to them by those labels. Seedance R2V (reference-to-video) shares the `@Image1` syntax. Nano Banana 2 also accepts "the first image / second image" wording, but the skill says to stick with `@Image1` for consistency across the pipeline.